Whenever a `claude-fable-5-1` response is cut short, a lab equipment ordering agent deletes the final block, which says the work was interrupted, and retries with the trimmed message. Its developer isn't sure that this cleanup is right.

That block is a progress update, a `thinking` block that can close a Claude API response stopped on `max_tokens`, `model_context_window_exceeded` or `stop_sequence` shortly after a tool call or result. With `display: "updates"` (beta `thinking-display-updates-2026-08-18`) it reads `This part of the response was interrupted before it finished.`

It should stay in place. To continue, the agent sends the assistant message back unchanged, including that block and its signature. It then adds a `user` message holding a `tool_result` for each `tool_use` block in the assistant message. If Claude Fable 5.1 requested two supplier lookups, the `user` message carries two results.